**Channel reset compared with channel removal**

A channel reset in Claude Tag clears a Slack channel's settings and leaves its sessions and memory in place, memory being what Claude keeps about the channel between sessions. Channel removal reaches further: it deletes settings, sessions, and memory, and it can't be undone. Reserve removal for a retired channel that used Claude, or for a channel whose sessions or memory nobody needs anymore. Access to the Claude Tag API is restricted to Claude Enterprise organizations, and the API is in beta.